**What does the Anthropic Terraform provider let me read about a Slack workspace we've hooked up?**

Use the `anthropic_beta_claude_tag_slack_workspace` data source. It represents a Slack workspace that your organization has connected, whether the workspace was connected itself or through its Slack Enterprise Grid. It returns the settings that the workspace stores, or, when you use the `include_inherited` argument, the settings that apply in the workspace.

```hcl
data "anthropic_beta_claude_tag_slack_workspace" "example" {
  find_one_by = {
    slack_workspace_id = "T0123ABCD"
  }
  include_inherited = true
}
```

The provider, installed from `anthropics/anthropic`, is in public beta, and Anthropic warns that breaking changes may require updates to your configuration.